**Incident review: lost prompt cache hits after an effort router shipped**

*Summary.* A coding assistant on Claude Sonnet 5, served through the Claude API, uses prompt caching so that its tools, system prompt and message history are read from cache on repeat requests. A new router began choosing the top-level effort for each request. Cache hits became unreliable.

*Cause.* The effort level and the thinking settings are part of the prompt, so altering them alters what is cached. On Claude Opus 5, Claude Sonnet 5, Claude Fable 5, Claude Mythos 5 and earlier models, a different top-level effort can miss on everything: tools, system prompt and messages. On other models the tools and system prompt survive the change, but messages can still miss, so a model change alone would not have removed the risk.

*Ruled out.* The same release changed the thinking `display` setting and wrote out one value that was already the default. Both changes leave the tools, system prompt and message caches intact.

*Second finding.* Some tasks involved thinking long enough to outlast the 5-minute cache, so they missed even with constant settings.

*Actions.*

1. Top-level effort is now fixed for the life of a conversation.
2. The router steers by adding guidance to the latest user message, which keeps the whole cache. Appended per-message effort is the other kind of adjustment that keeps it.
3. Long-thinking tasks use the 1-hour cache duration, which preserves hits across them.
4. Capacity estimates now assume that any change to the thinking type, the thinking budget or the top-level effort invalidates the entire cache.